**I ran `/tui default` and even set `CLAUDE_CODE_DISABLE_ALTERNATE_SCREEN=1`, but `claude attach` still opens fullscreen. Is my config broken?**

Your config is fine. In Claude Code, background sessions that you open from agent view or with `claude attach` always use fullscreen rendering, the research preview mode that draws on the terminal's alternate screen buffer. Neither the `tui` setting nor `CLAUDE_CODE_DISABLE_ALTERNATE_SCREEN` applies to them.

The reason lies in how attaching works. To show the session, the attaching terminal enters the alternate screen buffer, and the classic renderer has no scrollback or mouse handling there. For sessions other than these background ones, `CLAUDE_CODE_DISABLE_ALTERNATE_SCREEN=1` still forces the classic renderer.